**Per-call subagent cap versus session cap in Claude's orchestration mode example: same thing?**

No. The Python example limits how many subtasks the model may queue in one call to Workflow, the tool that fans work out to parallel subagents:

```python
subtasks = all_subtasks[:MAX_TOTAL_SUBTASKS]
```

That slice applies to each call separately, so it says nothing about the total when a session contains many Workflow calls. Budget enforcement is a different control, and this deliberately small example leaves it for you to add. A harness for real workloads typically keeps a count of all subagents launched from the start of the session to its end, and it refuses any launch that would exceed a hard cap. With that cap in place, a runaway plan cannot exhaust your quota.